Repeated values in a database URL are allowed by an upgraded self-hosted Claude Managed Agents server only when they don't disagree. The rule covers five items: user, password, host, port, and database. If the query, meaning the part after the `?`, gives one of them differently from the rest of the URL, the server doesn't start. To repair the string, keep the value from the query and delete the other one. This holds for upgrades from every release.